An IP allowlist is a beta setting that an organization configures in the Claude Console, available since November 5, 2026. Once it is set up, requests to covered services from addresses that are not on the list are refused. This limits where a leaked API key can be used. The list accepts IPv4 and IPv6 addresses or CIDR ranges, up to 1,000 per organization.